**Keeping a live dashboard in view while chatting**

Bongani, a sales analyst, uses a connected tool that shows an interactive pipeline chart in Claude Desktop. He wants to keep the chart in sight while he asks question after question about it. His company runs Claude Desktop as a third-party deployment.

The side panel fits this need. For third-party deployments, Claude Desktop v6.6395.0 (2026-11-17) added a side panel in Cowork and Chat that keeps a connector's interactive app open next to the conversation. The chart is such an app, supplied by the connector for his sales tool.

With the app open in the panel, Bongani continues the conversation beside it and looks from Claude's reply to the chart as he goes. The panel was added in both Cowork and Chat, so he can work this way in either one on that version.